A nonprofit's finance volunteer has donations by month, donations by region, and a breakdown by three funding types, and is unsure which chart fits each. The graphing skill in the claude-tag-data-viz plugin (anthropics/claude-tag-plugins) tells Claude to let the data's shape, count and meaning drive the choice. Trends over time want lines or day bars, which suits the monthly figures. Ranked categories want horizontal bars, which suits the regions. Parts of a whole with few slices can be a pie, which fits the three funding types. Correlation wants a scatter. The skill adds that nothing limits Claude to those forms: stacked areas, dual axes, small multiples and annotated thresholds are all just code that Claude writes.